The night before a cutover, a developer at an e-learning vendor is writing a checklist for rerouting a university's tutoring requests. She wants to avoid a morning of rejected calls and a surprised client.

For a customer leaving Enterprise Frontier Safeguards (EFS) on Claude Platform, two checks come before any requests move. The first is a check for refusals. The workspace without EFS, where the traffic is headed, can also refuse the customer's requests once their approval ends. She should review how to serve customers without EFS before switching.

The second check applies if the customer holds their own bucket. In that case the platform asks the customer before moving the traffic. The workspace without EFS doesn't use a customer's own bucket or key, so the university's bucket won't be used for the rerouted requests.